**Our alerting treats `stop_reason: "max_tokens"` as a truncated answer, and it fires on every cache warm-up. Is something broken?**

Your alert is catching normal behavior. A Claude API pre-warm call, meaning a request with `max_tokens: 0` sent to write the prompt cache ahead of real traffic, comes back in a fixed shape:

- `content` is an empty list: `content: []`.
- `stop_reason` is `"max_tokens"`.
- `usage` is populated.

No text was cut off, because none was generated: the API ran prefill, wrote the cache at your `cache_control` breakpoint and returned. Exempt these calls from the truncation rule, and make sure no handler reads a first content block that isn't there. The `usage` block holds the useful information, with zero output tokens billed and the normal cache-write charge reported under `cache_creation_input_tokens`.